The author of a meeting note-taking bot for Windows wants it to begin recording the moment it is allowed to, with nobody pressing a button. In the Zoom Meeting SDK, the callback `onRecordPrivilegeChanged(bool bCanRec)` fires when the user gains or loses the privilege to record. The example listener in the partner-built Zoom plugin (anthropics/knowledge-work-plugins) accepts an optional `std::function<void()>` in its constructor, defaulting to `nullptr`, and stores it as `m_onPermissionGranted`. It runs that function only when `bCanRec` is true and a function was supplied:

```cpp
void MeetingRecordingCtrlEventListener::onRecordPrivilegeChanged(bool bCanRec) {
    if (bCanRec && m_onPermissionGranted) {
        m_onPermissionGranted();
    }
}
```

The plugin's setup code passes in a lambda that calls `attemptToStartRecording()`, which gives the bot's author the automatic start.